Conditional power under 20% is the trigger for stopping a trial for futility, while crossing a pre-specified boundary is the trigger for stopping on efficacy. A third category, safety, looks at deaths above a threshold, excess serious adverse events and specific Grade 4 toxicities. No fixed figures are given for the last two: the template holds `[threshold-fold increase]` for serious adverse events and `>[X]%` for toxicities, to be completed in the protocol. Together these form the stopping rules in Section 10.6, Safety Oversight, of Anthropic's clinical-trial-protocol skill.